**Decision guide: when to choose Modern Minimalist**

Modern Minimalist is one of the themes in theme-factory, a skill in Anthropic's anthropics/skills repository on GitHub. Skills are folders of instructions, scripts and resources that Claude loads dynamically for specialized tasks. The questions below test whether this theme suits a given piece of work, using what its file, `skills/theme-factory/themes/modern-minimalist.md`, says about it.

*Is the work one of the kinds the theme is meant for?* Under the heading "Best Used For", the theme file lists five uses: tech presentations, architecture portfolios, design showcases, modern business proposals and data visualization. A slide deck about a software product matches the first of these, and a collection of building designs matches the second.

*Is a gray look wanted?* The file presents Modern Minimalist as clean and contemporary, and it calls the palette a sophisticated grayscale one intended for maximum versatility. Work that depends on a vivid signature color will not find that color here, because the palette is described as grayscale.

*Is a single sans typeface family acceptable?* The theme specifies DejaVu Sans Bold for headers and DejaVu Sans for body text. It names no other font, so a project that requires a serif heading or a separate display face would be departing from the theme as written.

When all three answers are yes, as with a modern business proposal meant to look contemporary in gray tones and set in DejaVu Sans, the work lines up with the theme file's own recommendation.